**What does the tools list look like if I want Claude to search and fetch from inside code execution rather than directly?**

That setup is programmatic tool calling on the Messages API. You make code execution the only directly callable tool, then use `allowed_callers` to mark search and fetch as callable from it. The June 25, 2026 Claude Cookbook agentic search harness, which tests `claude-sonnet-5-5`, defines it in Python:

```python
TOOLS = [
    {"type": "code_execution_20260521", "name": "code_execution"},
    {
        "type": "web_search_20260318",
        "name": "web_search",
        "max_uses": 10_000,
        "allowed_callers": ["code_execution_20260521"],
        "response_inclusion": "excluded",
    },
    {
        "type": "web_fetch_20260318",
        "name": "web_fetch",
        "max_uses": 10_000,
        "max_content_tokens": 1_000_000,
        "allowed_callers": ["code_execution_20260521"],
        "response_inclusion": "excluded",
    },
]
```

The `"response_inclusion": "excluded"` setting keeps search and fetch results in the sandbox. Your API key needs access to all three server tools.